**What do I need before writing my first tool schema for Claude?**

Two practical things are needed: a Claude API key, and an SDK or cURL setup that works. The feature you'll be using, defining tools, has stable status across its listed platforms. These are Microsoft Foundry, both the Anthropic managed and Google managed variants of Claude Models on Google Cloud, Claude Platform on AWS, Amazon Bedrock, Amazon Bedrock (bedrock-runtime) and the Claude API.